**"Open and searchable" as a readiness check**

"Open and searchable" is one of five readiness checks for multiplayer AI in Claude Academy's course "Building Effective Human-Agent Teams." Before AI agents are brought into a team's work, the team confirms that what people and agents need can be openly found and searched, rather than sitting in private documents and DMs (direct messages). The check carries a warning: if most of the team's work lives in those private places, agents will struggle to stay up to date.